**Q: Which status codes should tinyshop's API return for errors?**

Rule 28, the API rule in the `RULES.md` of the tinyshop sample in Anthropic's claude-cookbooks repository, maps four kinds of error to four status codes:

- Bad input answers 400.
- A forbidden action answers 403.
- An unknown id answers 404.
- Missing stock answers 409.

The rule adds that none of these cases ever answers 500. An order that fails for lack of stock should therefore come back as 409, and a request the person isn't allowed to make should come back as 403. The sample's README names `tinyshop.api.handle()` as the way into the shop.